An engineering manager has already approved a chat assistant for his team. Now a developer proposes letting the AI click around a desktop and browse websites, and the manager wonders whether his earlier risk review covers it.

The README of the Anthropic Computer Use Demo, in the anthropics/claude-quickstarts repository, indicates that it may not. It warns that computer use, where Claude controls a desktop computer through tools, is a beta feature and "poses unique risks that are distinct from standard API features or chat interfaces." It adds that these risks are heightened when computer use interacts with the internet, which is what the developer has in mind. Separately, the README notes that the Beta API used in the reference implementation is subject to change, and it points to the API release notes for the most up-to-date information.